The long-request check in the Anthropic TypeScript SDK examines `max_tokens` on non-streaming Messages requests and estimates how long the request could run. A value of 21,333 or lower passes. Anything higher pushes the estimate beyond 10 minutes, and the SDK throws an `AnthropicError` without sending the request to the Claude API. The check is inactive when a `timeout` has been set on the client or on the request. Because `AnthropicError` is the parent class of `APIError`, a check for `APIError` doesn't match this error.